A signing certificate or client secret can expire. An Identity Provider change can break logins. A group mapping, which assigns roles based on Identity Provider group membership, can remove the administrators. Each of these events is an example of how a Claude or Claude Console organization using single sign-on (SSO), available for Team plans, Enterprise plans and Console organizations, can end up with no Owner or Admin able to sign in. That state is being locked out of admin access, and Anthropic Support handles it when contacted from an Owner's or Primary Owner's address.